**Q: We haven't deployed any device policy for Claude Desktop extensions. What governs installs by default, and are unsigned ones blocked?**

Unsigned extensions are allowed in that situation. Four device keys, which are settings a device management tool installs on a computer, relate to desktop extensions: `isDesktopExtensionEnabled`, `isDesktopExtensionDirectoryEnabled`, `isDesktopExtensionSignatureRequired` and `developerModeEnabled`. While none of them is set on a computer that signs in to claude.ai, your organization settings decide what members can install there. On Team and Enterprise plans, that includes the allowlist in **Organization settings > Connectors**, which is off by default unless your organization's configuration turns it on. To stop members from installing unsigned extensions, have IT set `isDesktopExtensionSignatureRequired` to `true`.